`evaluated_permission: "allow"` on a Claude Managed Agents `agent.custom_tool_use` event tells the client to run the custom tool right away. The client passes `event.name` and `event.input` to its tool code, then sends a `user.custom_tool_result` event with `custom_tool_use_id: event.id`. In this TypeScript branch, which uses the SDK's beta namespace, `callTool(name, input)` is a function that you write:

```typescript
case "allow": {
  await client.beta.sessions.events.send(session.id, {
    events: [{
      type: "user.custom_tool_result",
      custom_tool_use_id: event.id,
      content: [{ type: "text", text: await callTool(event.name, event.input) }],
    }],
  });
  break;
}
```